**If the endpoint lets us in, we're cleared to use our own bucket. Correct?**

*I'm planning the rollout and treating API access as the green light.*

That assumption skips a gate. For Enterprise Frontier Safeguards (EFS, in beta) customer-owned storage, Anthropic has to approve your organization to use the feature, and the ability to send requests doesn't show that it has. An organization can be able to call the Claude Admin API's External Storage endpoints (an External Storage is Anthropic's record of your bucket) while still unapproved. In that state, registering a bucket fails, and the response directs you to your Anthropic account team. Contact them when you see that message. A different failure, `error.details.error_code` set to `organization_not_eligible`, means that customer-owned storage isn't available to the organization.